The 8am MyCase plugin connects Claude to MyCase, 8am's legal practice management software, and lets attorneys and staff ask Claude to find and read case documents. Among its stated limitations is a condition on two document features: document text extraction and document content search depend on the firm's MyCase plan.